An operations manager oversees two plants. One has no library of past quality records that can be searched. The other has old defect reports but no records of the fixes. She worries that a blank history line from either will be read as a clean record.

The `ncr-writeup` skill in Anthropic's Claude for Manufacturing plugin gives each case explicit wording in the nonconformance report (NCR). With no searchable library, it tells Claude to write "no searchable history available" rather than nothing. Where prior NCRs exist with no CAPA (corrective action) records, both facts are reported: `prior_ncrs_found` counts the earlier NCRs, and the line says that whether a fix held cannot be judged. The skill directs Claude to `reference/recurrence-and-escape.md` for this step. Her first plant gets the no-history sentence, and her second gets a count plus that caveat.